Lifesight's connector for Claude provides 22 tools, covering two areas: marketing measurement and budget planning. Examples include `get_mmm_report`, where MMM stands for Marketing Mix Modeling, and `compare_budget_scenarios`. For people new to the connector, the setup guide includes example questions meant to help them get started with their Lifesight workspace in Claude.